`limit` is an optional query parameter of the Claude API's beta Get Activity Summaries endpoint, `GET /v1/organizations/analytics/summaries`. It states the number of results per page, accepts values from 1 to 1000 and defaults to 100. It does not yet shorten the output, because the day series, at most 366 entries, is currently returned in full on one page. The endpoint requires a Claude Enterprise plan and an API key with the `read:analytics` scope.